A tabletop role-playing companion app holds its whole campaign setting in one long string passed as `system`. The developer read somewhere that reusing it across turns means restructuring that string into an array of objects, and is dreading the refactor across a dozen files.

No refactor is required for automatic prompt caching in the Claude API. Because `cache_control` sits at the top level of the request, `system` can stay a plain string, and the last cacheable block is cached automatically. The TypeScript SDK pattern:

```typescript
const response = await client.messages.create({
  model: "claude-opus-5-6",
  max_tokens: 16000,
  cache_control: { type: "ephemeral" },
  system: "You are an expert on this large document...",
  messages: [{ role: "user", content: "Summarize the key points" }],
});
```

The campaign string must remain byte-identical between calls, since a change anywhere in the prefix invalidates what follows.